Before asking for tests, Olga used to paste a long description of her team's test framework, naming style and preferred assertions, worried that generated tests would look foreign to reviewers. Claude Code does that groundwork itself. When generating tests, Claude examines the project's existing test files to match the style, frameworks and assertion patterns already in use, so it can produce tests that follow the project's patterns and conventions. Olga's effort is better spent on the part she has to supply: being specific about what behavior she wants to verify. A request like "add tests for the cart" leaves that open, whereas "add tests verifying that the cart total updates when an item is removed" tells Claude Code exactly which behavior to check.